Commands in Dev's Claude Code sandbox need a JWT, a pair of AWS keys, and a secret buried inside a structured environment value. He wants those credentials masked, so he put options in his repository's project settings, and nothing happened.

Claude Code 2.1.224 (August 7, 2026) added sandbox credential-masking options for these three cases:

- `extract` and `onExtractNoMatch` for structured env values
- `decode: "jwt"` with `maskClaims` for JWT-aware masking
- `awsPairs`/`sigv4` for AWS SigV4 re-signing

Two conditions came with them. They need `network.tlsTerminate`, and they are honored only from user settings, managed settings, or settings passed with `--settings`. Project settings are not on that list, which explains Dev's result. He should move the options to one of the three accepted places and configure `network.tlsTerminate` as well.